**Q: I still have the Documents plugin installed, but Claude Code never calls its `doc_*` tools anymore. Do I need to reinstall or re-enable it?**

Reinstalling won't help. The Documents plugin was retired, and Claude Code 2.1.359 (January 5, 2027) removed support for it. From that release, Claude Code stopped running the plugin's `doc_*` tools, which is why you no longer see them used even though the plugin is still on your machine. Nothing is misconfigured on your side. Since Claude Code no longer runs those tools, you can uninstall the Documents plugin.